Connecting a directory to Claude for Government is a one-time, tenant-wide job, so an organization's Group mappings page has no place for the SCIM base URL or secret token. Deciding which organization a directory group is routed to isn't handled there either. Both belong to the tenant portal's Identity and access page: the connection details go under SCIM provisioning, and group-to-organization routing goes under Provisioning rules.